**Claude API rejects my thinking `display` value**

*Sent `"updates"`. Got the error below. Is the value wrong?*

```text
thinking.{type}.display: Input should be 'summarized', 'omitted'
```

The value is real, but it requires a beta. The `display` setting in `thinking` controls what you see of Claude's reasoning. This 400 `invalid_request_error` shows up when the value is unknown, or when it's `"updates"` and the request doesn't include the beta.

Either send one of the listed values, `"summarized"` or `"omitted"`, or add the beta that matches the feature:

| Value | Feature | Beta |
|---|---|---|
| `"updates"` | Progress updates | `thinking-display-updates-2026-08-18` |
| `"titles"` | Thinking titles | `thinking-display-titles-2026-12-01` |

In your case, add `thinking-display-updates-2026-08-18`.